**Getting a stuck conversation moving again**

One Claude Mythos 5.2 conversation keeps returning a 400 error because an instruction in `system` was reworded and its thinking blocks now fail the prefix check. To recover, have the API discard the invalid blocks on that conversation's subsequent requests. Enabling this everywhere to silence errors is the wrong use, since losing thinking carries a cost. The value that does it is `"drop_block"`, placed in the `thinking` parameter and sent with the beta header `thinking-binding-controls-2026-08-01`:

```json
{
  "type": "adaptive",
  "block_binding": {"prefix_mismatch_behavior": "drop_block"}
}
```